A reviewing agent returns its verdict on a draft, and something has to decide whether to revise again or move on. In Claude Managed Agents (beta), the deciding is done by the program the session's agent wrote: it reads the returned result, chooses what comes next, and can order more revisions until the review passes or the allotted rounds run out. This repeating and choosing happens within a phase, a named stage of the program, which is called a workflow.